Limited review capacity is why a developer outside Anthropic may see a pull request closed with no review at all. The Anthropic DevRel team states that it cannot take on reviewing outside changes to its collection of Claude Code setups, skills and demos, which it shares as-is, so outside contributions are not being accepted yet. In the case where an outside pull request does get accepted, a CLA (Contributor License Agreement) check asks its author to sign beforehand. This policy belongs to anthropics/claude-code-playground on GitHub.